Working directory, environment and the `restart` action behave as documented for Anthropic's bash tool when a long-lived shell stands behind it. Developers adapting the orchestration mode example (Claude API, Python SDK, `claude-opus-5-6`) for production should add such a shell, because the example starts a new subshell for every call to keep the code clear. The persistent session that the example leaves out is part of the contract of the tool type `bash_20250124`.